**Looking for an option that rejects unreadable reasoning**

No option exists to make the Claude API refuse a request because it carries reasoning the current model cannot read. As of 2026-09-03, the API leaves such a `thinking` block out of the call and answers normally. Claude Fable 5 receiving blocks that Claude Fable 5.1 produced is one such case; the client's `messages` array is not edited, so the blocks remain in its history. The test responsible is the model check, and it was given no error setting.